**Is dictation in the Claude Office add-in processed on my computer?**

No, the audio leaves your device. When you are signed in to Claude for M365 with a Claude account and you dictate, the add-in streams the audio through Anthropic's server at `pivot.claude.ai` to Anthropic's transcription service. The streaming happens while you speak, not as a recording sent afterward. The transcribed text comes back along the same path, from the transcription service through `pivot.claude.ai` to the add-in. That address is also the host that serves the add-in itself, so anyone mapping where data goes should list it as the relay for dictated audio in both directions.